**Which models should my preflight check cover?**

*I want to validate configs before calling the API. When I create a Claude Managed Agents session with `async_tools`, I assume every model mentioned anywhere, advisor included, has to support them?*

Not every one. In the Managed Agents beta, the check at session creation covers two things:

- The agent's model, taken after any configuration overrides are applied, so validate the overridden value.
- The model of every predefined agent that the agent lists. This holds even for a predefined agent that the session never starts.

The advisor's model is not checked, so your preflight can skip it. If a checked model fails, the API returns a 400 with code `async_tools_unsupported` and a message containing `does not support async tools`, naming that model.